Kwame logs which model answered each question in his pharmacy-stock chatbot, which receives replies from the Claude Messages API incrementally. His code waits for the closing event and tries to read the model name from it, but nothing is there.

He is reading the wrong stream event. The `message_stop` event has only its `type` field. The Message object arrives in the `message_start` event, in a field called `message`, and that object has fields such as `model`, `role` and `usage`. Kwame's Python now captures it there:

```python
if event["type"] == "message_start":
    model = event["message"]["model"]
elif event["type"] == "message_stop":
    finished = True
```

One field of that Message object is not filled in yet. `stop_reason`, the reason the response stopped, is null in the `message_start` event of a streaming response.